Sprint planning at a vineyard-tour booking company includes a ticket titled "first Claude call from our AWS account." The developer estimating it wants to know what must exist before any request can succeed.

Claude Platform on AWS, the Anthropic-operated platform reached through an AWS account, has these prerequisites:

1. An active AWS account with a subscription to Claude Platform on AWS.
2. The AWS CLI, installed and configured.
3. Outbound web identity federation enabled on the AWS account. This is a one-time step that lets the gateway mint a token to forward to Anthropic.
4. The workspace ID, which starts with `wrkspc_`.
5. IAM permission to call the API: `aws-external-anthropic:CreateInference` on the workspace, plus `sts:GetWebIdentityToken` and `sts:TagGetWebIdentityToken`.
6. The `aws-external-anthropic:CallWithBearerToken` IAM action, needed if the app authenticates with an API key.

Each item can become its own subtask on the ticket.